**Choosing a MongoDB retrieval pattern for a Claude Managed Agent**

The Claude Cookbook's MongoDB Atlas fraud-review example for Claude Managed Agents defines four Python builders, each returning an aggregation pipeline to pass to `coll.aggregate(...)` with `pymongo`. Pick by the question the agent has to answer.

**"What means something similar?"** Use vector search. `build_vector_pipeline(qvec, limit=3)` emits a `$vectorSearch` stage that returns the documents whose embedding lies nearest the query vector. Its filter on the `status` field admits only decided cases, so a pending transaction retrieves precedents that already have an outcome.

**"Where does this exact term appear?"** Use full-text search. `build_lexical_pipeline(query, limit=3)` runs `$search` with BM25 ranking for keyword and phrase matching over text fields. Embeddings blur exact names, IDs and codes, and this pattern catches them.

**"What ranks well on meaning and wording together?"** Use hybrid search. `build_rank_fusion_pipeline(qvec, query, k=3)` fuses the vector ranking and the full-text ranking into one list by reciprocal rank. The `$rankFusion` stage runs both inputs server-side, with no merging in the client and no extra round-trip, and it requires MongoDB 8.0 or later.

**"Who is connected to whom?"** Use graph traversal. Similarity cannot show that money leaves an account and comes back to it; `$graphLookup` can, by following `sender.account_number` -> `recipient.account_number` links.

```python
graph_doc = next(
    iter(coll.aggregate(build_graph_pipeline("ACC-RING-A", collection=coll.name))), {"chain": []}
)
ring = summarize_ring(graph_doc, seed_account="ACC-RING-A")
```

`summarize_ring` condenses the chain into signals such as `network_size`, `circular_flow` and `suspicious_patterns`. On the sample data, `ACC-RING-A` gave `network_size=4`, with circular flow and suspicious patterns both true. The graph result is a relationship signal, and the example deliberately keeps it apart from the similarity ranking.